Counting won or created opportunities in Common Room works differently above and below 100 records. When a bucket holds more than 100, Claude requests `recordCount` with `limit` 1 for every combination of month, stage group and type, then pages through nothing but the amount field to total the money. At 100 or under, one request for the properties `[stage, amount, created, close, "recordCount"]` with `limit` 100 returns everything, and Claude does the arithmetic. This rule comes from roi-attribution, the Common Room plugin skill that ties rep activity to Salesforce outcomes.